Rosa builds a market research assistant and has been told to merge her helper agents into one. She is not sure the advice fits, since her assistant looks into many unrelated companies at the same time.

Anthropic's October 22, 2026 article "Building agents: When to fold subagents into your main agent loop" says that subagents, meaning agents with their own context window, tools, and instructions, still have their place, including at the research frontier. It recommends them when any of these conditions holds:

- A single agent loop hits measurable performance degradation from context bloat.
- Multiple tasks need to be tackled in parallel with fresh context windows that can be discarded once the task is done.
- A single agent struggles to select appropriate tools, or the system prompt contains conflicting instructions.

Rosa's parallel, disposable lookups match the second condition.